**Q: I mistyped a flag in the MCP Inspector CLI and the command ran anyway, with just a warning. Where did my flag go?**

It went to your server. With an ad-hoc stdio target, meaning a server command typed directly on the command line such as `node build/index.js`, the MCP Inspector CLI forwards any flag it doesn't define to that command.

When the forwarded flag looks like a misspelled Inspector option, the CLI says so on stderr and still runs. Typing `--tool-agr` in place of `--tool-arg` produces this message:

```text
warning: --tool-agr was passed to the server; did you mean --tool-arg?
```

The run continues after the warning, so check stderr if a tool argument seems to be missing, then correct the spelling and run the command again.